Anthropic's Claude Cowork product guide says that plugins, the installable toolkits for a role or workflow, are worthwhile when a request depends on the organization's specific context: its pipeline, its playbooks, its templates, or its customers. For one-off questions or general knowledge, such as "what's MEDDIC?" or "draft a cold email", the guide advises skipping the plugin and just asking Claude.